The computer use and browser use toolsets in the Claude API take their prompt caching marker, `cache_control`, on the toolset entry itself. The resulting breakpoint falls after the toolset's definition. A member's `configs` entry does not accept `cache_control`, since all members of the toolset load as one definition. The field to add at toolset level is:

```json
"cache_control": { "type": "ephemeral" }
```